The `tool_choice` type `any` and strict tool use can be paired in a Claude API request. `any` requires Claude to call one of the tools, and strict tool use is enabled with `strict: true` on the tool definitions. Together they guarantee that a tool call occurs and that its inputs match the schema. The pairing needs a model that accepts forced tool use, such as Claude Opus 5, since models like Claude Opus 5.6 reject `any` with a 400 error.